**Five beliefs about preserved thinking on the Claude API, corrected**

On Claude models with preserved thinking (Claude Opus 5.5 and Claude Sonnet 5.5 among them), editing the system prompt, tools or an earlier message can make later thinking invalid; the request then fails the prefix check and can receive a 400 error. These beliefs get the details wrong.

**"A thinking block with no text is padding."** Its reasoning is held, encrypted, in the `signature`, which makes it a complete block. A library, proxy or gateway must hand it to the caller like any other.

**"Any new URL in an old message is an edit."** For a file sent by URL, the comparison is made on the bytes that the API fetched. Re-signing an expired link to the same, unchanged file does no harm.

**"Removing a beta header is the cautious choice."** A proxy that strips `anthropic-beta` and still forwards `thinking.block_binding` produces a request that gets a 400 error. The header and the field should both travel unchanged.

**"Dropping a turn's thinking drops the turn."** After you summarize or cut older turns yourself, you either remove the kept turns' thinking or send `"drop_block"`. In both cases Claude goes on reading those turns, minus the thinking. `"drop_block"` relies on the beta `thinking-binding-controls-2026-08-01`.

**"If middleware repaired the request, the caller needn't know."** A successful recovery covers the request that the middleware forwarded, but the caller's own history still contains the change. Middleware that recovers from a prefix-check failure on someone's behalf should report that it did.